**Briefing: availability and latency in Shopify's Sidekick**

**Subject.** Sidekick is Shopify's conversational commerce assistant, which runs on Anthropic's Claude through Google Cloud. The points below come from Anthropic's customer case study on Shopify and from Andrew McNamara, Shopify's Vice-President & Head of Machine Learning. At the time of the case study, Sidekick used Claude Sonnet 4.5.

**Availability.** The case study states that Google Cloud hosts multiple Anthropic models, and that this helps keep Sidekick available 24/7. McNamara tied the requirement to merchants' revenue. "Resiliency and uptime are so critical," he said. "If we're delaying a merchant's first sale because Sidekick isn't there for them, we take that very seriously."

**Latency.** Latency is the delay before a response arrives. The pairing of Claude and Google Cloud is reported to deliver multi-step analysis while keeping the sub-second response times that natural conversation requires.

**Why small delays add up.** A question that needs several pieces of information leads Sidekick to orchestrate tool calls, both in parallel and in sequence. In Anthropic's account, each of those calls benefits from Google Cloud's reduced latency, and every hundred milliseconds saved per tool call compounds into natural, flowing conversations.

**Shopify's assessment.** McNamara judged the balance between speed and answer quality in these words: "The reasoning capabilities are great and the trade-off between latency and quality is the perfect sweet spot for us."